# Walkthrough: finding out who accepted a risk

Directory sync (SCIM) is off for an organization, yet the Compliance API's Security posture endpoint rates the control `passed`. The entry from `GET /v1/compliance/organizations/{organization_id}/security_posture` includes these fields:

```json
{
  "id": "directory_sync_enabled",
  "status": "failed_check_accepted_risk",
  "rating": "passed",
  "current_value": "Off",
  "desired_state": "On"
}
```

The `status` explains it: the automatic check fails, and an attestation with the value Accepted risk is in effect. Every control in that condition is rated `passed`, and manual controls show it as `attested_accepted_risk`.

To learn who made the attestation, read `attestation.attested_by`. Whether it is filled depends on the key's scopes:

| Scopes on the key | Outcome |
| --- | --- |
| `read:compliance_org_data` only | `attested_by` is `null` |
| `read:compliance_user_data` only | 403 |
| Both of those | `attested_by` can be filled |
| `read:org_audit` | `attested_by` can be filled |

It can still be `null` with the right scopes, for example when the person's account has been deleted.

A filled `attested_by` identifies the person only by `user_id`. That value matches the `user_id` of the `actor` on the attestation activity. For a name and email address, look it up with List organization users, which covers current members.

Any comment saved with the attestation is out of reach here. The endpoint returns `null` for every `comment`, with `comments_status` set to `not_enabled` or `not_permitted`, even when the Security posture page displays a comment.

This method does not extend to every attestation. The `failed` rating includes controls attested as Failed (`control_failed`) and failing automatic checks with a Completed attestation in effect, which the page shows as Passed. For both, `attestation` is `null`.